An exam-prep service for apprentice electricians is comparing hosting options. Its tutor works through wiring calculations at a high setting and eases off for flashcards later in the chat, and the team wants as many models as possible to experiment with.

That mid-chat switch is per-message effort, a Messages API beta enabled with `mid-conversation-output-config-2026-07-01`. The number of supporting models depends on the platform:

| Platform | Models |
| --- | --- |
| Claude API | 10 |
| Claude Models on Google Cloud (Anthropic managed or Google managed) | 10 |
| Microsoft Foundry (hosted on Anthropic) | 10 |
| Claude Platform on AWS | 8 |
| Amazon Bedrock (`bedrock-runtime`) | 6 |
| Microsoft Foundry (hosted on Azure) | 5 |
| Amazon Bedrock | 3 |

The ten-model options give the widest choice. The shorter lists are not simply nested inside each other: Claude Mythos 5.1 is among Amazon Bedrock's three but absent from Claude Platform on AWS's eight, so the team also checks model names.